**Where does the self-hosted Agent Proxy's binary come from, and why does `downloads.claude.ai` show up?**

The proxy has its own Claude Code, and on a VM and in Kubernetes that Claude Code downloads the proxy's binary from the Anthropic API. On a VM, the proxy's Claude Code is itself installed and updated from `claude.ai` and `downloads.claude.ai`, which is one reason you'd see those hosts. Another is the proxy's `doctor` command, which checks that it can reach `downloads.claude.ai`.

These connections are separate from the calls the running proxy makes for itself, such as heartbeats and token requests, which go to the Anthropic API.